Before launching an invoice-parsing service on OpenShift, an engineer wants proof that the pod can really swap its cluster-issued identity for Claude API credentials. She needs to know what a good result looks like.

The swap is the token exchange of Workload Identity Federation (WIF): the pod presents its projected service account token, a JWT signed by the Kubernetes cluster, and Anthropic checks it against a federation rule. A successful exchange returns two values she can inspect:

- `access_token`, which starts with `sk-ant-oat01-`
- `expires_in`, a value expressed in seconds

If she sees that prefix and an expiry, the exchange worked. A failed exchange looks different: an opaque `401` `authentication_error` response with the message `Authentication failed`. In the running service she need not track `expires_in` herself, because the Anthropic SDK refreshes the access token automatically once the pod's federation environment variables are set.